**The `additionalDirectories` setting in Claude Code**

`additionalDirectories` is a Claude Code setting that sits under the `permissions` key in `.claude/settings.json`. It lists directories outside the working directory that Claude may read and edit. This example, saved as `packages/api/.claude/settings.json`, names two sibling packages:

```json
{
  "permissions": {
    "additionalDirectories": [
      "../shared",
      "../web"
    ]
  }
}
```

A session working from `packages/api/` with this configuration can read and edit files in `packages/shared/` and `packages/web/`.